The `verdict` field in `RULE_REVIEWS.json`, the file where Claude Code's code-modernization plugin stores a person's decisions on business rules, takes one of three values. Each matches an option that the `modernize-review` command offers: `confirmed` for Right, `wrong` for Wrong, or not wanted, and `discuss` for Not sure. An entry for a rule the person accepted looks like this:

```json
"RULE-004": { "verdict": "confirmed", "at": "<ISO time>", "title": "<the rule's title>", "note": "<their words, optional>" }
```